**Pre-downscaling images on the Claude API**

Pre-downscaling means shrinking an image to the smallest resolution a task needs before sending it to the Claude API. The Claude Cookbook guide "Cost Optimization on the Claude API", published August 9, 2026, tested it on an insurance claim photo of car damage. At its native 2048x1536, the request measured 4,088 input tokens. Reduced to 960x720, the same request measured 928. Both numbers came from the token counting endpoint, which reports input size without running inference, and the requests used the guide's default Opus model.